**Q: We still have `coworkTabEnabled` in our Claude Desktop configuration. Some users see a warning in the app and others don't. Why the difference?**

The app version explains it. Claude Desktop v5.11492.0 (2026-11-12) and later showed users no in-app warning for the managed configuration keys `coworkTabEnabled`, `chatTabEnabled` and `chatAdvancedFileAnalysisEnabled`. Versions 4.16336.0 to 5.1231.2 could still show the warning from November 17, 2026 while one of those keys was still set.

Users who see it are therefore likely on a version in that older range. On newer versions the keys did not disappear from view for administrators, since logs and the diagnostic report still listed them.